# Troubleshooting: 400 `invalid_request_error` right after replacing a workspace key (Claude API, Python SDK)

**Symptom.** An integration ran on a legacy workspace key, the key type that acts as no one and works only in the workspace it was created in. You put a new personal or service account key in `ANTHROPIC_API_KEY`, and Claude API calls now fail with a 400 whose message begins "This API key is not scoped to a workspace".

**Cause.** The new key is scoped to the organization. Such a key works in several workspaces, so each Claude API request has to name one in the `anthropic-workspace-id` header.

**Fix A: the integration needs more than one workspace.** Keep the key and send the header. The Python SDK can set it once per client:

```python
workspace_client = Anthropic(
    default_headers={"anthropic-workspace-id": "wrkspc_01AbCdEfGhJkLmNpQrStUvWx"},
)
```

Admin API requests refuse this header, so leave it out of them.

**Fix B: one workspace is enough.** Create the replacement scoped to the workspace of the old key, which is the recommended scope in this case. Requests can then omit the header. If you want a service account key, an organization admin is the person to ask.

**Where you are in the migration.** Moving from a workspace key to a personal or service account key has four steps: decide the type, create the key, deploy it, and retire the old one. This error belongs to deployment, when you swap the key wherever the integration reads it, typically the environment variable or a secrets manager entry. Once the error is gone, retire the workspace key in order: disable it on the API keys page in the Claude Console (`platform.claude.com/keys/api-keys`), check that requests still succeed, and delete it last. Deletion is permanent.